A newly set-up user often knows neither where to begin nor what the tool is capable of. Anthropic's corporate-legal plugin answers both problems with one offer made after the practice profile is written: a tailored, specific list of the plugin's concrete capabilities. The offer is unnecessary, and is left out, if a concrete first task already came up while the user was being interviewed. This instruction to Claude comes from the plugin's cold-start-interview skill.